A travel agent on the Claude API receives one response that asks for weather, flight status and hotel availability, yet the turn takes as long as the three lookups added together. The likely cause is a loop that executes them one after another. The feature at work is parallel tool use, and its latency benefit appears only when the calls run concurrently, every result returns in one user message ahead of any text, and the code leaves parallel calls enabled. A tool with side effects or an ordering requirement, such as making a booking, may have to stay sequential.